Most mornings, a support lead at a software company learns about outages from angry customers, and an engineer then scrolls through logs by hand to find the cause. She wonders whether problems could be caught before users write in.

etoro, the multi-asset trading and investing platform, was in the same position, according to Anthropic's customer case study. Before etoro deployed its Claude-based agents, production issues came to light through customer reports or through manual log checks. The case study describes a different routine once the agents were running: they watch the logs and they watch every release. Most of what the agents find is fixed within hours. etoro's internal agents are built on Claude Code, and the company has more than 20 of them working alongside teams such as IT operations and DevOps.